Claude Managed Agents honors the workspace geo configured in the Claude Console. Workspace geo is the data residency setting for where data is stored at rest and where endpoint processing occurs, distinct from the `inference_geo` pin on an agent's model configuration. Claude Platform on AWS is a special case: workspace geo cannot be configured there, and Managed Agents sessions on that platform run with workspace geo `"us"`, currently the only available value.